**No full-sweep script in the latency eval**

Readers who want to repeat the sweep behind the Claude Cookbooks latency cookbook will find no script in the `desk_agent` package that runs one in full. The notebook does offer a function whose rules match those of the loop the cookbook's authors used, apart from stopping a task at `TIME_LIMIT`, a cutoff absent from their loop. That function is `run_task()`.